**Footnotes for an internal policy bot**

An HR assistant built on the Claude Messages API should print a footnote after each statement it takes from the handbook. Passing handbook excerpts as search results is not enough, because Claude produces no citations for them unless asked. The developer must opt in on every excerpt in the request: turning footnotes on for the vacation policy and leaving them off for the travel policy makes the request fail. Once all excerpts agree, a model such as `claude-opus-5-6` adds references to the text blocks that rely on them. The switch is this field on each `search_result` block:

```json
"citations": { "enabled": true }
```